IAM, the cloud provider's access control, governs who reaches a workspace on Claude Platform on AWS and on Claude Models on Google Cloud (Anthropic managed). An AWS IAM policy can name a workspace and grant or deny access to it. A Google Cloud IAM role applies to every workspace in the project, so workspaces within one project don't limit who can read, use or manage their resources. Review this before relying on workspaces to separate Files API tenants.